**Briefing: the README's role in an anthropics/claude-code-playground entry**

Several items on the pre-flight checklist of the GitHub repository anthropics/claude-code-playground, found in `_template/PREFLIGHT.md`, turn on the README that each entry keeps in its folder.

*Structure.* The README follows the template at `_template/README.md`. It must state which public model was used and describe how the entry was built.

*Reproducibility.* The README serves as the test of whether an entry runs. Starting from a clean checkout and supplying nothing beyond placeholder configuration, a reader who follows it should get a working entry. Any environment variables the entry needs are documented in `.env.example`; a real `.env` file is never used for this.

*Third-party notices.* Every third-party product that the entry names receives a line in the README's Third-party notices section. More broadly, names, logos, assets, datasets and trademarks belonging to others appear only where permission was given or the use is clearly nominative. The entry's assets are either the repository owners' own or openly licensed, and they are attributed where that is required.

*Transcript.* The template includes a place to link the session transcript. A contributor who publishes one must first read it end to end and check it against all the earlier checklist items, among them the bans on secrets, internal links, customer data and unreleased models.

*Final check.* Apart from the README, the checklist closes with one more condition: the private repository's pre-flight scan has to pass when run locally.